Hannah pays for a personal Claude Max subscription, and the design agency that hired her as a front-end developer has just invited her work address to its Claude for Teams plan. Claude Code's browser login is open, and she isn't sure which credentials it expects.

Both plans log in to Claude Code with a claude.ai account, and what matters is which account she picks. Subscribers to Claude Pro, Max, or Ultra log in with their own claude.ai account. Members of Claude for Teams or Claude for Enterprise log in with the claude.ai account that their team admin invited them to.

For agency work, Hannah runs `claude` and signs in with the invited work account. For her personal projects under Max, she signs in with her own claude.ai account.